**I assumed business-pulse would just drop a markdown file on me in place of a chat answer. Is that how it delivers?**

That's not how it works. The business-pulse skill in Anthropic's small-business plugin delivers a full pulse page alongside the chat version of the brief, never instead of it, and it never defaults to a markdown file. Claude picks the format by checking the `Output preference` stored in the owner's `## Business context` block. The default is a visual artifact, an HTML page in the house style. A preference of "best for skill" also yields the visual artifact, on the skill's reasoning that "a pulse is scanned, not filed."